A newly hired associate sees a colleague comparing contracts inside Claude and asks what she needs before she can do the same. The Litera connector for Claude is for current Litera customers, and its listing sets out three general requirements. She needs a Litera Platform account. A tenant administrator at the firm must have enabled the connector and granted entitlements. Onboarding must also be completed. Individual features add their own conditions: comparisons require a Practice of Law Pro or Advanced license, and Firm AI Search and the Foundation tools require the matching Litera Foundation products. Since the tenant administrator decides who can use the connector, that person is the one to ask about her access.